Dan Ávila and Seth Hobson are the two engineers whose community work Anthropic highlighted when it announced Claude Code plugins on October 9, 2025. Ávila's plugin marketplace, a curated collection for discovering and installing plugins, offered plugins for DevOps automation, documentation generation, project management, and testing suites. Hobson had curated over 80 specialized sub-agents in his GitHub repository, giving developers instant access to them via plugins.